Diego does most of his work in Claude Code cloud sessions, some in his own cloud environment and some in one that his organization shares. He wants Claude to keep consulting a second, stronger model in those sessions after January 2027.

That consultation is the Claude Code advisor, which is deprecated and turns off in January 2027. The `CLAUDE_CODE_ENABLE_DEPRECATED_ADVISOR` environment variable, set to `1`, keeps it usable, and it requires Claude Code v2.1.353 or later.

For cloud sessions, Diego adds the variable to his cloud environment's variables and then starts a new session. For the shared environment, he asks an Owner of his organization to add it. Anthropic's recommendation is to choose a single strong model with `/model` instead, since Claude Code has been optimized to run without the advisor.